AI Fluency for Builders is a course offered on Claude Academy, and its last step is a final course quiz. That quiz closes the course by going back over what it covered: the 4D Framework and the builder's toolkit, the writing of product requirements and acceptance tests with AI, and the evaluation of AI output. It contains 8 questions, and passing it earns the learner a completion badge.